A marketing analyst ran a query that reported 1,234 rows, yet only 1,000 turned up in the reply. He wants the missing ones.

Snowflake SQL API v2 results are split into partitions, as the snowflake-api reference in Anthropic's claude-tag-plugins repository explains. The `partitionInfo[]` array has one entry per partition:

```json
"partitionInfo": [
  {"rowCount": 1000, "uncompressedSize": 524288},
  {"rowCount": 234,  "uncompressedSize": 122880}
]
```

Partition 0 is returned inline with the `200` response. The rest are fetched with `?partition=N`, so his remaining 234 rows come from:

```
GET /api/v2/statements/{handle}?partition=1
```

Partition responses after the first are gzip-compressed (`Content-Encoding: gzip`) and contain only `data`, with no metadata, so he keeps the column descriptions from the first response. Partitions are immutable and independently fetchable for 24 hours.